**Finding the project share of a tag value's cost**

A total for a cost code can combine claude.ai project usage with tagged chats and sessions outside projects. To isolate the project part, request rows split by both tag value and project, then sum, per value, the rows that carry a project ID. In the Usage and Cost Analytics API, that means keeping `tags.claude_apps[<key>]` (with your tag key) and also grouping by `claude_project_id`. Eligible Claude Enterprise organizations can run these chat and session tag reports in beta.